**Worked example: planning type for a music streaming dashboard**

The frontend-design plugin's README offers this sample request:

```
"Create a dashboard for a music streaming app"
```

The plugin's frontend-design skill, in the anthropics/claude-plugins-official repository, directs Claude to plan before writing any code. What follows traces how those instructions apply to this request, with attention to type.

The first pass produces a short design plan, described as a compact token system with four entries. Under color go 4–6 named hex values for the core base palette. Under layout goes a concept worked out in one-sentence descriptions and ASCII wireframes, including whether the dashboard's content is left aligned, centered or justified. Under principles goes high-level guidance on what makes this page unique. Under type go the typefaces and the role each plays.

Filling in the type entry means applying the skill's typography rules. The dashboard gets one family or two, and a pair must be clearly distinct. The choice should be deliberate, avoiding the default families used on any other project. The scale follows the default guidance of The Elements of Typographic Style, with intentional weights, widths and spacing, and any headline type does active design work. Lines default to under 80 characters. If the body face is a serif, lines may run slightly longer and line-height should be slightly greater than for a sans-serif.

The second pass checks the plan against the brief. Claude is told to work through a similar prompt and see whether it arrives somewhere similar. Suppose the type entry comes out like the generic default for any comparable page. That entry is then revised, with an account of what changed and why. Code for the dashboard is written only after the plan's relative uniqueness is confirmed, and it follows the revised version.